`scim` is the `source_type` value the Admin API reports for a Claude Enterprise group that the organization's identity provider provisioned. Its counterpart is `direct`, which labels a group created in claude.ai. Each group carries a `source_type`, so reading that one field separates provisioned groups from those made by hand.